**Q: Does Claude Code pin the certificate of a Claude apps gateway on every request? Our laptops go out through an HTTPS proxy.**

It pins the certificate, but it doesn't check the pin on everything. On first connect, the Claude Code CLI fingerprints the Claude apps gateway's TLS leaf certificate and pins it per hostname. The pin is checked again in three situations: during sign-in, on silent session refreshes, and when fetching managed settings. Inference requests use standard TLS validation without the pin.

Your proxy changes this, because requests routed through an HTTPS proxy skip the pin check. Add the gateway host to `NO_PROXY` on developer machines so those requests stay direct. If the machines also set lowercase `no_proxy`, add the host there as well, or model requests still go through the proxy.